# Worked Example: Mapping an Agent's Run to Planned MCP Interceptor Hooks

Consider an agent that gets a prompt from a Model Context Protocol (MCP) server, reads a resource, requests an LLM completion, calls a tool, and then runs a workflow specific to its application. Which steps fall under the interceptor design that the MCP Interceptors Working Group planned in its charter of 2026-04-21?

| Step | Category |
| - | - |
| Prompt get | MCP operation |
| Resource read | MCP operation |
| LLM completion | Non-MCP context operation |
| Tool call | MCP operation |
| Custom workflow | Non-MCP context operation |

The plan calls for lifecycle event hooks on MCP operations. Three of them appear in this run, and sampling and elicitation complete the list of five. The hooks are also meant to be extensible to context operations outside MCP, so the completion and the custom workflow are within reach of the design.

Suppose the developer wants two things at the tool call: a check that yields pass or fail, and a change to the payload. The check is a job for a validator, and the change is a job for a mutator. With two interceptors involved, their order matters, and priority-based chain ordering is one of the group's specification topics. A trust-boundary-aware execution model and audit mode semantics are also in that specification work.

One question stays outside the exercise. How a particular host executes hooks internally, as Claude Code does with its internal hook execution engine, is not something the group standardizes. Its work covers the protocol-level interface. The design was still a plan as of 2026-04-21.